# How to submit a remote MCP server to Claude's Connectors Directory

These steps take an internet-hosted MCP server from finished code to a submission in the Connectors Directory developer portal. Complete the first four before opening the portal.

1. **Check your account.** Any paid Claude plan can submit through the portal. Plan, role and organization requirements also apply, and they are identical whether you submit a connector or a plugin.

2. **Make authentication work for Claude's client.** If your tools act on a user's account, use OAuth 2.0. If they serve public data, the server can run with no authentication. Neither Verified status nor any separate approval is needed for authentication to work.

3. **Try the server inside Claude.** Add it as a custom connector, start a conversation, and call each tool from that conversation. The portal has a step named **Test & launch** that asks you to confirm you did this.

4. **Collect the listing materials.** You need:
   * a documentation URL
   * a privacy policy URL
   * a support contact
   * an icon
   * carousel screenshots, if the server is an MCP App (a remote MCP server that surfaces interactive UI)

5. **Start the submission.** Open the developer portal at [claude.ai/directory/manage](https://claude.ai/directory/manage), select **Submit new**, and choose **MCP connector**.

The **MCP connector** option is for remote servers, MCP Apps included. A plugin has its own submission process.